**I'm writing a parser for a Managed Agents thread stream. Will it only ever send messages, or do I need to handle other shapes?**

Plan for many shapes. The Claude API's beta Stream Session Thread Events endpoint (`GET /v1/sessions/{session_id}/threads/{thread_id}/stream`) returns `BetaManagedAgentsStreamSessionThreadEvents`, which represents one server-sent event in a single thread's stream. That type is a union of 44 event types. Among them are `BetaManagedAgentsUserMessageEvent`, `BetaManagedAgentsUserInterruptEvent` and `BetaManagedAgentsUserToolConfirmationEvent`, with 41 more beyond those three.

A parser that assumes every event is a message would mishandle interrupts, tool confirmations and the rest, so determine what kind of event arrived before reading its contents.